**Q: Our contracts live in Ironclad, and our sister team uses NetDocuments. Can Claude Cowork get drafts from either, and where does the output go?**

Both have connectors. You add one connector for each tool you want Claude to use, and you control its permissions and access. The Ironclad connector pulls the counterparty draft and your playbook from the Ironclad workflow. The NetDocuments connector reads the incoming draft and your playbook from the matter workspace. In both cases the clause table, which holds the clause-by-clause review, is written to your working folder, the folder you selected for the task. With Ironclad, the redline is written to that working folder as well.